**Q: Why is `reply_mode` null on every workspace I read with `anthropic_beta_claude_tag_slack_workspaces`?**

That is expected. The Claude Tag `reply_mode` setting controls how Claude takes part in a Slack channel, and its options are `always_awake`, `automatic`, `mention_only` and `thread`. Only a channel stores a reply mode, and no settings level passes one on, so it is always null on a workspace. This data source in the Anthropic Terraform provider (public beta) returns workspaces, so `settings.reply_mode` is null on all of them. Settings such as `model` and `guest_policy` work differently, since for those the nearest settings level that sets the value decides.